**Q: If my button says "Publish," should the confirmation message reuse that word? I believe Anthropic's frontend-design skill asks for that, but I want to be sure.**

You have it right. The frontend-design skill in the claude-plugins-official repository says an action keeps the same name through the whole flow. Its example is the one you describe: a button reading "Publish" produces a toast, the brief confirmation message, that reads "Published."

The skill also explains why. It describes an interface's vocabulary as the signposting for someone navigating the product, and it states that "Cohesion and consistency are how people learn their way around." The rule covers the entire flow, so the button and the toast are only two of the places where the name should match.